`from anthropic import Anthropic` is the import that begins a Python program for Claude Managed Agents (beta). It takes the place of the Claude Agent SDK imports from `claude_agent_sdk`: `ClaudeAgentOptions`, `ClaudeSDKClient`, `create_sdk_mcp_server`, and `tool`.

```python
from anthropic import Anthropic

client = Anthropic()
```

From that client, the ported program reaches three namespaces: `client.beta.agents` for agent definitions, `client.beta.environments` for environments, and `client.beta.sessions` for sessions and their events.